**Which strings turn off Claude's external page tools**

Out of the box, Claude's tools work on external pages in the Claude desktop app's Browser pane. Just two strings change that, `"disabled"` and `"disable"`, each recognized in either case. One of them goes in the `browserExternalPageTools` key of `managed-settings.json`:

```json
{
  "browserExternalPageTools": "disabled"
}
```

With any different value the tools stay on, and if that value is a non-empty string, a warning is logged. This managed key applies to the desktop app and not to the Claude Code terminal CLI.